A developer at a furniture retailer has already settled on a design: support staff will look at a shopper's web page alongside the shopper and help them through checkout. Now she needs implementation detail on drawing tools, hidden fields and session codes.

The `zoom-cobrowse-sdk` skill covers this stage. It belongs to the partner-built Zoom plugin for Claude in Anthropic's knowledge-work-plugins GitHub repository, and it is a reference skill for the Zoom Cobrowse SDK on the web. Its description says to use it after routing to a collaborative-support workflow, when implementing browser co-browsing, annotation tools, privacy masking, remote assist or PIN-based session sharing. The skill is background reference rather than a starting point, so it fits once the support workflow is clear, as hers is. It links onward to guides such as Get Started, Session Lifecycle, JWT Authentication, Customer Integration and Agent Integration.